**I've got two messages sitting in the Claude Code queue plus a half-written third one. Is there a way to push them through now instead of waiting?**

Yes, press `Ctrl+Enter`. The two queued messages are sent immediately, and whatever draft is in the input box gets queued behind them. You need Claude Code v2.1.275 or later for this.

There are a few limits. In shell mode, where the input starts with `!`, the key just adds your command to the queue. Depending on what Claude is doing, sending now may interrupt the turn. Terminals that don't report extended keys pass `Ctrl+Enter` as a plain `Enter`; use `Ctrl+X Ctrl+S` there, which works in any terminal.